**I set supports1m on `sonnet` and no 1M option appeared**

*My understanding was that putting `supports1m` on a `sonnet` entry would cover whichever Sonnet model our LLM gateway serves. In Claude Desktop on third-party (3P), the 1M context window entry never shows up in the model picker.*

The setting doesn't carry over from an alias. `supports1m` takes effect only when the entry's `name` matches the model ID that the picker uses. If discovery returns full model IDs and your entry is named with a bare alias such as `sonnet`, nothing matches, so the 1M context window entry stays missing. Look at your gateway's `/v1/models` response, copy the exact ID it returns for the model, and set `supports1m` on an entry whose `name` is that ID.